`rtms_stream_id` is the Zoom RTMS webhook payload field that provides `streamId`, the last of the three values in the handshake signature message. The same webhook payload provides the middle value too: `meeting_uuid` for meetings and webinars, or `session_id` for Video SDK. These origins are listed in the RTMS connection architecture guide of the partner-built Zoom plugin in anthropics/knowledge-work-plugins.

```javascript
const idValue = payload.meeting_uuid || payload.session_id;
const message = `${clientId},${idValue},${streamId}`;
```